**"Finish the egress policy": the three steps**

Finishing the egress policy is the procedure that removes the pods' direct route to Anthropic on a running Claude Enterprise MCP tunnel stack on Helm. It applies when the HTTP forward proxy was added under `mcpServers`, and it starts once the tunnel client's `doctor` check shows each pod using that proxy. The steps run in this order:

1. In `values.yaml`, give `networkPolicy.egress.anthropic` the forward proxy's IP ranges and port.
2. Remove only the forward proxy from `networkPolicy.egress.mcpServers`.
3. Apply the change to the running tunnel stack.